A legal operations manager at a retailer has just onboarded a new law firm to handle employment disputes. Her first instinct is to add a note about the firm to each of the four matters it will take over.

The README for the Litigation Counsel Plugin (litigation-legal) in Anthropic's claude-for-legal repository advises a different fix. Every skill in the plugin, meaning each workflow such as intake, briefing or status, first reads the house practice profile:

```
~/.claude/plugins/config/claude-for-legal/litigation-legal/CLAUDE.md
```

Because that file is read first every time, it is where house-wide changes belong. The README's instruction is: "If your risk appetite changes or you bring on new outside counsel, update it — don't paper over it in individual matters." She should therefore add the firm to the profile, and do the same whenever the company's risk appetite shifts.